**`container.skills` entries (Claude Messages API)**

`container.skills` lists the skills loaded in the container that a Claude Messages API request used, and it can be null. A container is reported on the `Message` response when a container tool such as code execution was used. Each entry in the array has three fields. `type` is either `"anthropic"` or `"custom"`. `skill_id` is a string. `version` is a string of 1 to 64 characters that holds the resolved version, and for custom skills this value is a skill version ID.